**Q: We'd like our Claude apps gateway to use the Claude API that Anthropic itself runs, but go through our Google Cloud project. Is that possible?**

Yes. The service you're describing is Claude Models on Google Cloud (Anthropic managed): Anthropic operates the Claude API, and you reach it through your own Google Cloud project. In the gateway's configuration file, `gateway.yaml`, the `upstreams` section lists where inference goes. Add an entry there with the `anthropicGoogleCloud` provider:

```yaml
upstreams:
  - provider: anthropicGoogleCloud
    project_id: example-prod
    workspace_id: wrkspc_01ABCDEFGHIJKLMN
    auth: {}
```

Don't confuse it with the `vertex` provider, which sends requests to Google Cloud's Agent Platform instead. The `anthropicGoogleCloud` upstream needs gateway replicas on Claude Code v2.1.307 or later.